**Three status messages for an MCP App download**

A download request from an MCP App in Claude ends in one of three ways, and each gets its own message: "Download started." on success, "The download didn't finish." when `isError` is true, and "The download couldn't be confirmed." when the promise rejects. Repeat clicks do nothing while a request is pending, and the button disappears where downloads aren't offered. In this TypeScript handler for `app.downloadFile`, `app` is a connected `App` from `@modelcontextprotocol/ext-apps` (1.1.2 or later), `button` and `status` are elements of the view, and `contents` holds the file.

```ts
if (app.getHostCapabilities()?.downloadFile) {
  let waiting = false;
  button?.addEventListener("click", async () => {
    if (waiting) {
      return;
    }
    waiting = true;
    let message = "Download started.";
    try {
      const { isError } = await app.downloadFile({ contents }, { timeout: 600_000 });
      if (isError) {
        message = "The download didn't finish.";
      }
    } catch {
      message = "The download couldn't be confirmed.";
    }
    waiting = false;
    if (status) {
      status.textContent = message;
    }
  });
} else {
  button?.remove();
}
```